**Q: Could someone give me the click path for making a new MCP tunnel? And will traffic flow right afterward?**

In the Claude Console, with the admin role and access to the MCP tunnels research preview:

1. Open `platform.claude.com/workspaces/default/resources/mcp-tunnels`.
2. Choose the workspace in the sidebar's workspace picker.
3. Click **New tunnel** and type a name, which is required.
4. Turn on **Set up programmatic access** if you want it. This step is optional.
5. Click **Create tunnel**. The Console provisions the tunnel and opens its detail page.

Traffic will not flow yet, since creation establishes no connectivity. That happens once two things are true: the tunnel stack running in your network has dialed in with the tunnel token, and a CA certificate is registered on the tunnel.